**Some of our users keep a coding conversation with Claude Opus 4.8 going all afternoon. What do they get in return for the higher token count?**

In interactive settings, Claude Opus 4.8 reasons more after user turns, and that is the main reason it tends to use more tokens there. Over a long, interactive coding session, this extra reasoning can improve three things: long-horizon coherence, instruction following, and coding capabilities.

The trade-off is the increased token usage you noticed. To get both performance and token efficiency from a coding product on Claude Opus 4.8, set the effort parameter to `xhigh` or `high`, add autonomous features such as an auto mode, and reduce the number of human interactions your product requires.